Imagine two companies sending the Claude API the same correctly spelled beta name, where only the first has access to that experimental feature. The second company's request fails with a `400` error. A third developer who mistypes a beta name gets a `400` of the same kind. Missing organization access and an invalid name are the two conditions that produce the Claude API's "Unexpected value(s) ... for the `anthropic-beta` header" message.